A sales team that wants call-ready lead lists built from inside Claude can find a plugin for that purpose in the Claude marketplace. The plugin supports prospecting and enrichment, and it draws on a B2B intelligence platform that supplies verified phone numbers, company signals and lookalike targeting. It is called Lusha, after that platform, and it is listed at claude.com/marketplace/plugins/lusha.